# Three Constructor Patterns for Claude Platform on AWS

A client for Claude Platform on AWS, Anthropic's own service reached through AWS infrastructure, needs an AWS region and a workspace ID. The environment variables for them are `AWS_REGION` and `ANTHROPIC_AWS_WORKSPACE_ID`. Across Java, Rust, Go, Ruby and PHP, construction follows three patterns.

**The from-environment helper.** Java and Rust name the environment in the call itself. In Java, `AwsBackend.fromEnv()` produces a backend that is handed to the client builder. The class is imported as `com.anthropic.aws.backends.AwsBackend`, and its artifact, `com.anthropic:anthropic-java-aws`, sits beside `anthropic-java` with a matching version. Rust enables the feature with `cargo add anthropic --features aws`.

```java
AnthropicOkHttpClient.builder().backend(AwsBackend.fromEnv()).build()
```

```rust
anthropic::platforms::aws::Client::from_env()?
```

**The config struct.** Go passes a context first and a configuration struct second. The name `anthropicaws` is an alias for the import path `github.com/anthropics/anthropic-sdk-go/v2/aws`, available after `go get github.com/anthropics/anthropic-sdk-go/v2`.

```go
anthropicaws.NewClient(ctx, anthropicaws.ClientConfig{})
```

**Optional named arguments.** Ruby and PHP accept the two values by name, or take no arguments when both variables are set. Ruby uses snake_case names and PHP uses camelCase.

```ruby
Anthropic::AWSClient.new(aws_region: "...", workspace_id: "...")
```

```php
new Anthropic\Aws\Client(awsRegion: '...', workspaceId: '...')
```

Each of these two languages installs an AWS library next to the Anthropic one: `gem install anthropic aws-sdk-core` for Ruby and `composer require anthropic-ai/sdk aws/aws-sdk-php` for PHP. Ruby's capitals matter, because writing `AwsClient` in place of `AWSClient` ends in a `NameError`.